**I use Research a lot for my market write-ups, and since the Chat and Cowork options disappeared from my message box I'm not sure how to start it. Is there a shortcut?**

There are two ways to start Research in the new Claude experience, the version that merges Claude Cowork and chat. The shortcut is a command you type:

```
/deep-research
```

If you prefer clicking, select the "+" button below the chat input and then choose "Research."

On Pro, Max, and Ultra plans, a message box without separate "Chat" and "Cowork" options is how the new experience looks; an account that still shows both options doesn't have it yet. Team and Enterprise plans get it where Chat and Cowork unified is turned on.